Forty city chapters need checking before a travel guide publisher goes to print, and the publisher's Claude agent works through them one after another. The chapters don't depend on each other, so they could be handled side by side.

Anthropic's orchestration mode example for the Claude API does this with a custom tool named `Workflow`. The tool splits a large task into independent subtasks, runs them as parallel agents and collects their results. Its input has one required property, `subtasks`, an array of strings in which each string is a subtask prompt. In Python, with the description shortened:

```python
WORKFLOW_TOOL = {
    "name": "Workflow",
    "description": (
        "Orchestrate a multiagent workflow: split a large task into independent subtasks "
        "and run them as parallel agents, then collect their results."
    ),
    "input_schema": {
        "type": "object",
        "properties": {
            "subtasks": {
                "type": "array",
                "items": {"type": "string"},
                "description": "Independent subtask prompts to run as parallel agents",
            }
        },
        "required": ["subtasks"],
    },
}
```

Fan-out multiplies token usage, because one request can spawn many subagent conversations. The publisher should use it where the work justifies that cost.